Rafael, a platform engineer, runs Claude Code in a terminal where his setup includes `CLAUDE_CODE_DISABLE_EXPERIMENTAL_BETAS`. He notices that every tool from his MCP (Model Context Protocol) servers loads at the start of a session. He sets `ENABLE_TOOL_SEARCH=true` to get on-demand loading back, and it has no effect.

The first variable wins. Outside the desktop app's Code tab, `CLAUDE_CODE_DISABLE_EXPERIMENTAL_BETAS` keeps MCP tool search off. Tool search is the feature that defers MCP tool definitions until Claude needs them, and setting `ENABLE_TOOL_SEARCH` yourself can't override the block.

If the betas variable has to stay, the route runs through his organization. On Claude Code v2.1.227 or later, an organization can keep tool search on under this variable through managed settings. Whether that override applies depends on how users sign in and connect, so Rafael should raise it with his administrator.